**Context management and Claude Sonnet 4.5 in the Anthropic TypeScript SDK**

Context management features were added to the Anthropic TypeScript SDK in version 0.65.0 on 2025-09-29, the same release that added support for Claude Sonnet 4.5. About a month later, version 0.68.0 (2025-10-28) extended context management with the ability to clear thinking. That ability was therefore not among the additions in 0.65.0.